Farid runs the network at a logistics firm where traffic passes through a company proxy. Developers complain that the Code tab in the Claude Desktop app forgets their login every week or two and shows `Sign in again to continue` for local and SSH sessions.

The app version is the thing to check. Before Claude Desktop v5.11492.0, the Code tab could lose its saved sign-in when a company proxy or gateway answered its background renewal with a JSON error.

For local, WSL, and SSH sessions, a prompt up to about once a month for each account and organization on each computer is routine. Prompts within three weeks on an older version call for an update to v5.11492.0 or later. Because Farid's organization turns off auto-updates, the developers ask their administrator for that version. If the prompts continue afterward, the next step is to contact support.